# `options.title` in `forkSession()`

`options.title` is an optional string that names the new session created by `forkSession()`, the TypeScript Agent SDK function that copies a session's transcript into a fork. Its default is `undefined`. When no title is given, the SDK builds one itself: it derives the title from the original session and follows it with `(fork)`.

```typescript
import { forkSession } from "@anthropic-ai/claude-agent-sdk";

// sessionId is the UUID of an existing session
await forkSession(sessionId, { title: "Alternative schema design" });
```